**Agent limits in the attack surface analysis**

The agents in the attack surface analysis of the Claude Security plugin for Claude Code are told to read the code, to build, install and run none of it, and to make no network call. These limits are instructions, not an enforced boundary. The analysis runs in the user's Claude Code session under the same trust model as a scan, meaning under the user's permissions with no isolation added by the plugin. The skill behind the analysis pre-approves reads of any file, and it pre-approves no write and no command.